**Collect more, clean less before a feedback analysis**

A survey export with blank fields, interview notes typed up from handwriting and comments full of typos might look as though they need tidying before analysis. That cleanup can be skipped when the files are going to the Claude app, since Claude copes with such data even when the formats are mixed. The time saved on arranging perfect columns is better spent gathering feedback that is as comprehensive as possible.